**Getting a skill usage report when you're on a phone or browser**

The skill usage report in Claude Code has to be requested on the machine that hosts the session. Asking for it from a phone or browser through Remote Control yields only this reply:

```text
Skill usage reports are not available on this connection.
```

Two routes work, both on the host machine: typing the command in the terminal, or passing it from the shell with `claude -p "/skill-doctor"`. The slash command behind the report is `/skill-doctor`.